`hostContext` carries layout hints from the host to an MCP App, an interactive interface that appears within Claude's conversational flow. Apps in Claude always fill the width of their container, and there are no fixed breakpoints. The design should be responsive across the range from 320px up to fullscreen, built with container queries and the CSS variables that `hostContext` provides.